`AnthropicError` is what the Anthropic TypeScript SDK throws when the SDK itself fails, as opposed to a connection problem or an error response from the Claude API. One example is the SDK refusing to send a long non-streaming request. In the class hierarchy, `AnthropicError` is the parent of `APIError`. A check for `APIError` therefore does not match a plain `AnthropicError`.